**Getting the content of one plugin version**

Kenji is tracking down a regression in his team's add-on and needs what shipped two releases ago. His script fetches that release and gets an object back, but he wanted the content itself.

He called the wrong one of two similar beta methods in the Anthropic TypeScript SDK. `client.beta.organization.plugins.versions.retrieve` requests GET /v1/organizations/plugins/{plugin_id}/versions/{version} and returns a `BetaPluginVersion`. `versions.download` requests the same path with `/content` on the end, GET /v1/organizations/plugins/{plugin_id}/versions/{version}/content, and returns a `Response` carrying that version's content.

```ts
const info = await client.beta.organization.plugins.versions.retrieve(version, { ...params });
const response = await client.beta.organization.plugins.versions.download(version, { ...params });
```

Kenji also has to watch the argument order. For both methods the positional argument is the version, not the plugin ID. `client` is the SDK client, and `params` is the request's parameters object.